`type`, `file_id` and `mount_path` are the keys of a file resource hash in the `resources:` array of `client.beta.sessions.create` (Ruby SDK, Claude Managed Agents beta). The type is the string `"file"`. The file ID is the `id` returned by an earlier `client.beta.files.upload`. The mount path, for example `"/data.csv"`, says where the file appears. With that hash included, the file is mounted in the new session.

```ruby
session = client.beta.sessions.create(
  agent: agent.id,
  environment_id: environment.id,
  async_tools: {type: "enabled"},
  resources: [
    {type: "file", file_id: file.id, mount_path: "/data.csv"}
  ]
)
```